A national weather agency's forecasters write bulletins with a vendor's editing tool that runs on Claude. The vendor sent a link, and the agency's developer is working through Anthropic's application when a step appears that seems meant for commercial companies. He is tempted to click through and enter whatever fits.

He should hold off. The step is a business check in the Verification Portal, Anthropic's site for applying to programs such as Enterprise Frontier Safeguards (EFS, in beta). When the portal asks a government agency for a business check during an application from a vendor's link, the agency should ask its Anthropic account team or contact Anthropic support before starting the check.

Support is at https://support.claude.com/en/articles/9015913-how-to-get-support. The order matters: the question goes to Anthropic before the check is started.